Members of a museum sign in to its iPhone guide through a server the museum already runs, and the developer wants every question to Claude to pass through that server with a token the server can check. Claude for Foundation Models, a beta Swift package that makes Claude a server-side model in Apple's Foundation Models framework on the OS 27 betas, handles this with the `.proxied` authentication mode, which is meant for production.

```swift
ClaudeLanguageModel(
  name: .sonnet5,
  auth: .proxied(headers: ["X-App-Token": "..."]),
  baseURL: URL(string: "https://api.example.com/claude")!
)
```

Requests for Claude Sonnet 5 go to the relay at `baseURL`. The relay adds the Claude API credential on the server side, which leaves the app bundle without any key. Whatever is in `headers` accompanies every request, giving the museum's server a way to authorize the caller. A proxy that needs no headers gets an empty dictionary, `[:]`.